Inviting a person to an organization from a shell takes one curl command against the Claude API. The body names the address and the role, while three headers supply the JSON content type, the API version `2026-10-21`, and a bearer token read from `$ANTHROPIC_API_KEY`:

```bash
curl https://api.anthropic.com/v1/organizations/invites -H 'Content-Type: application/json' -H 'anthropic-version: 2026-10-21' -H "Authorization: Bearer $ANTHROPIC_API_KEY" -d '{"email": "user@example.com", "role": "user"}'
```

The request reaches Create Invite, the beta endpoint `POST /v1/organizations/invites`.